**Q: I registered my identity provider and created a service account in the Claude Console. What connects the two?**

A federation rule (`fdrl_...`) is the link. In Workload Identity Federation, the rule binds a federation issuer (your registered OIDC provider) to a service account. It defines:

- **Match:** the conditions that an incoming JWT has to satisfy.
- **Target:** the service account that a matching JWT maps to.
- **Authorization:** the OAuth `scope` granted on the minted token, along with its lifetime in `token_lifetime_seconds`.

In plain terms, it says that when a JWT from issuer X has claims that look like Y, Anthropic mints a token for service account Z with scope S.